Does reasoning from the assistant turn that is still current take up input tokens? Yes, it does. Only thinking blocks from previous assistant turns can drop out of the total, and that happens only on Claude models that keep just the last turn, where the API strips them. The estimate returned by Claude's token counting endpoint (`messages/count_tokens`) therefore includes current-turn thinking as input.